A weather-alert service runs a scheduled pipeline that updates federation rules in its Claude organization. To keep it going, an engineer signs in on his laptop with `ant auth login --profile admin --admin`, prints the token, and pastes it into the pipeline's secrets. The job soon fails with 401 responses, and he pastes another.

The pasted token is short-lived, and nothing renews it once it sits in `ANTHROPIC_AUTH_TOKEN`. An Admin API key is no substitute, because the federation-rule, federation-issuer, and service-account endpoints accept only an access token with the `org:admin` scope.

For CI and other non-interactive workloads, Claude Platform's answer is Workload Identity Federation (WIF). The pipeline mints its `org:admin` access token through WIF instead of depending on a person logging in interactively, then sends it to the Admin API in the `authorization: Bearer` header.